**Our backend is stateless and stores only the message history between calls. Anything else to persist when Claude's script pauses for a tool result?**

Yes: the container ID. A paused programmatic tool calling response from the Claude API (code execution tool `code_execution_20260120` or later) includes a `container` field whose `id` identifies the code execution container holding Claude's code. Save it with the history. If programmatic tool calls are pending and the follow-up request has no container ID, the API rejects that request. In the Python SDK, it is an argument to `client.messages.create`, and passing it reuses the container:

```python
response = client.messages.create(
    model="claude-opus-5-6",
    max_tokens=4096,
    container="container_xyz789",
    messages=messages,
    tools=tools,
)
```

Here `messages` is the full history plus your `tool_result` message, and `tools` is the array from the original request.